Three pieces of data are never stored for a Claude API message thread (beta): the URL of an MCP server, its authorization token, and the `id` of a container. A continue request that relies on an MCP server or a container therefore has to supply those details again. Swapping in a new MCP authorization token between turns is permitted. The fields to resend are `mcp_servers` and `container`.